Despite its name, `allow_mcp_servers` gives code in a Claude Managed Agents (beta) sandbox access to no host at all. Managed Agents makes its MCP server connections from Anthropic's servers. This setting of a `limited` environment is off by default, and the recommendation is to leave it that way. SDK spellings vary: `allowMcpServers` in Java, `allowMCPServers` in PHP, `AllowMcpServers` in C#, and `AllowMCPServers` in Go.